# Troubleshooting entry: "Claude is disabled in this channel" in Claude Tag

**Symptom.** Someone mentions Claude in a Slack channel, and Claude Tag answers:

> Claude is disabled in this channel. Your admin can re-enable it here.

Two people in the same channel may report different wording. Only the first sentence is fixed. When the sender isn't a Slack workspace admin, the rest of the reply tells them to ask their Claude workspace owner to re-enable it, and the link goes to the Claude Tag product page instead of admin settings.

**Cause.** Where channels have per-channel switches, the **Enable Claude Tag in this channel** switch is off for this channel. The off state can come from three places: the channel's own page, the workspace the channel belongs to, or the **Slack** page, whose **Respond in all channels** switch is off.

**Fix for one channel.** An Owner or a Claude Tag admin does the following:

1. Open `claude.ai/admin-settings/claude-tag`.
2. Under **Claude's access**, open the **Channels** tab and select the channel.
3. On the **General** tab, turn on **Enable Claude Tag in this channel**.

**Fix at the Slack level.** When the off state is inherited from the **Slack** page, the admin can instead select the **Slack** row on the **Channels** tab and turn on **Respond in all channels** at the top of its **General** tab. This change reaches further than one channel: Claude comes back on in every other channel that inherits the switch from the **Slack** page.

**Check.** Mention Claude in the channel. A normal reply means the fix worked.